**Can I store the admin access token once and reuse it for months?**

*I'd like to save it next to our other secrets and have a Ruby job check our EFS storage whenever we need it.*

Plan on replacing it instead. The access token with the `org:admin` scope, which authenticates Admin API requests for customer-owned storage in Enterprise Frontier Safeguards (EFS, in beta), is short-lived. The signal to watch for is a 401 error: when a request comes back with that status, obtain a new token and put it in `ANTHROPIC_AUTH_TOKEN`, the variable that the Anthropic SDK for Ruby reads it from. The replacement needs the same `org:admin` scope and must belong to an account with the admin role. This holds for cURL, the `ant` CLI and the other SDKs too.